**Reading a Bedrock session's runtime and directory**

An ARN such as `arn:aws:bedrock-agentcore:us-east-1:111122223333:runtime/example-sandbox-a1b2c3d4e5` points to a Bedrock AgentCore runtime. For Managed Agents on Amazon Bedrock, the example session returned by the Claude API's beta Archive Session endpoint uses this ARN to identify its environment, and the field that holds it is `environment_id`. The same example gives `/mnt/workspace` as the session's directory path, under the field `working_directory`.